# Troubleshooting Claude Code 2.1.261 to 2.1.267: questions and answers

**My organization's policy did not load. Where is the reason?**
Check the "Organization policy" line in `/status` or in the output of `claude doctor`. Claude Code 2.1.261 added it to explain why the policy could not be loaded. One possible cause is a proxy not passing the endpoint through.

**The API sent no response headers. How long does the retry wait?**
From 2.1.261 it waits up to `API_TIMEOUT_MS`, which is 10 minutes by default. Earlier versions waited another 3 minutes.

**Why did the gateway return a 429 without trying another upstream?**
This is intended as of 2.1.267. When an upstream uses `forward_user_identity` and your email was forwarded, the gateway hands you the 429 as-is. Skipping failover to the next upstream keeps the proxy's per-user limits in force.

**A saved tool result looks incomplete. Was it cut?**
It may have been. Version 2.1.265 limited tool results saved to disk to 1 GB. The preview in the conversation tells you when the saved file was truncated.

**Why does auto mode no longer approve a diagram link?**
Since 2.1.261, auto mode regards a link that packs content into the URL of a public diagram renderer as an upload to that site. It is not auto-approved unless you asked for it.

**Why does a shell script now trigger the `rm` prompt?**
Version 2.1.261 broadened the dangerous-`rm` safety prompt. It now also catches `rm -rf` used on positional parameters and `rm -rf` inside double-quoted `sh -c` scripts.